mcp-server-fhir, the experimental SMART-on-FHIR server in anthropics/healthcare, can connect to `launch.smarthealthit.org` in two ways. Without authentication, it works with the bare `/v/r4/fhir` URL. A SMART login against the same host is different: it needs a sim-encoded `iss` value, which is obtained from the site's launcher UI. The README lists this among the server's limitations.